**Q: We just got a cease-and-desist with a response date in it. I assume we're legally required to answer by then, and that Anthropic's ip-legal plugin treats it that way?**

Not as a rule. The cease-desist skill in the ip-legal plugin of Anthropic's claude-for-legal repository says to note the sender's stated deadline, but that it "doesn't legally bind us (unless a specific statute gives it teeth)." The skill does not treat that as permission to let the date slide. In its words, "Ignoring a stated deadline entirely is a choice, not a default," and it notes that filing usually follows silence rather than the deadline date. These points come from a triage tool, and the skill itself says an attorney evaluates before you respond or decide to ignore the letter.